An agent in Claude Managed Agents (beta) that only searches and fetches from a known set of sites, using `web_search` and `web_fetch`, can stay on `limited` networking and skip `unrestricted` mode. Those tools follow the same host list as the cloud sandbox, so adding a site for them also lets code in the sandbox contact it. The list in question is the environment's `allowed_hosts`.